An on-call runbook for a parcel-claims assistant needs a checklist titled "Why did this customer's billing drop?" The assistant uses Linked billing (Claude Platform OAuth, beta), which charges Claude usage to each customer's organization. A connection ends in seven ways:

| Cause | Customer emailed? |
| --- | --- |
| The customer unlinks the app | Yes |
| The back end ends the connection through the API | Yes |
| An Admin of the developer's organization unlinks the customer in the Console | No |
| The back end reuses a refresh token more than 30 seconds after its first use | No |
| The approving test user is removed from **Test users** | No |
| The customer approves again with other scopes | No |
| The app is deleted | No |

Approving with other scopes replaces the connection with a new one, so that customer stays linked. The emails go to the customer's Admin and Billing members.